A beekeeping supply shop has a Python tool that drafts answers to customer questions with Claude Opus 5.6. It ran well in the company's first Google Cloud project, but after moving to a freshly created project, it gets a 403 error on each call.

The tool uses Claude Models on Google Cloud (Google managed), and `claude-opus-5-6` carries a project-level condition there. The Google Cloud project must have data sharing turned on, or it must have zero data retention approved for Claude Opus 5.6. Either one is enough, and a request to that model from a project with neither returns a 403 error.

This is one possible cause of a 403, so the developer checks the new project for those two states. If both are missing, getting one of them in place for the project is a precondition for calling Claude Opus 5.6.